Where does the switch for schema-validated tool inputs belong in a Claude API request? It sits in the tool's own definition, at the same level as `name`, `description`, and `input_schema`. The property is `"strict": true` (written `"strict": True` in Python), and it turns on strict tool use for that tool. A Python tool dictionary shows the placement:

```python
tool = {
    "name": "get_weather",
    "description": "Get the current weather in a given location",
    "strict": True,
    "input_schema": {
        "type": "object",
        "properties": {"location": {"type": "string"}},
        "required": ["location"],
        "additionalProperties": False,
    },
}
```